# Team note: who handles a Claude Desktop SSH failure

This note sorts SSH failures in Claude Desktop by the person who can resolve them.

**You, first.** When an SSH session won't connect or stops, do what the message tells you. Look the message up only if it gives no instructions or appears a second time, searching by the error's title or by the short reason that follows `Connection failed:`. Some fixes need nobody else. `Password or code not accepted` and `Sign in to <host> again` both report that the remote machine refused your login, and the response to either is to sign in again.

**The remote machine's administrator.** Escalate here when the machine goes on refusing your login. Include your username, the output from running `ssh -v` for the connection, and the fingerprint of each key that you use to sign in. This command, run in a terminal on your computer, prints a fingerprint:

```bash
ssh-keygen -l -f ~/.ssh/id_ed25519.pub
```

Swap `~/.ssh/id_ed25519.pub` for your own key file.

**Your organization's administrator.** `Blocked by policy` belongs to this person, along with any other message about the organization's settings. Forward the message that Desktop showed.

**A caution for third-party deployments.** An organization can run Desktop on a third-party provider such as Amazon Bedrock. In that case some SSH failures have different causes and different steps, and a separate third-party SSH guide covers them. Consult that guide in addition to the general steps.